# Model IDs for Claude Haiku 5.5 on each platform

A model ID is the string that tells an API which model should serve a request. Moving code from Claude Haiku 4.5 to Claude Haiku 5.5 starts with replacing that string, and the right replacement depends on the platform that the code calls.

On the Claude API, the new ID is `claude-haiku-5-5`. Claude Haiku 4.5 could be addressed there in two ways, as the dated `claude-haiku-4-5-20251001` or as the shorter `claude-haiku-4-5`. Claude Haiku 5.5 has only one form: `claude-haiku-5-5` is a fixed ID that carries no date suffix and has no separate alias.

Four other platforms use that same string. Claude Platform on AWS and Microsoft Foundry both move from `claude-haiku-4-5` to `claude-haiku-5-5`. Claude Models on Google Cloud comes in two variants whose Claude Haiku 4.5 IDs differed: the Anthropic managed variant used `claude-haiku-4-5-20251001`, and the Google managed variant used `claude-haiku-4-5@20251001`. Both now take `claude-haiku-5-5`.

Amazon Bedrock is the exception, with one ID for each endpoint:

| Bedrock endpoint | Claude Haiku 4.5 | Claude Haiku 5.5 |
| --- | --- | --- |
| `bedrock-runtime` | `global.anthropic.claude-haiku-4-5-20251001-v1:0` | `global.anthropic.claude-haiku-5-5` |
| `bedrock-mantle` | `anthropic.claude-haiku-4-5` | `anthropic.claude-haiku-5-5` |

On `bedrock-runtime`, either model also accepts a regional prefix where the table shows `global.`.

One arrangement does not carry over with the new ID. Claude Haiku 5.5 does not support Priority Tier, so an organization that holds a Priority Tier commitment on Claude Haiku 4.5 has to plan capacity separately.